**Server-managed settings for Claude Code: where do they come from?**

They come from the Claude admin console. If you administer Claude Code for an organization and want server-managed settings, the admin console is the place associated with them. The Claude Academy AI-native SDLC playbook counts server-managed settings among the controls that a platform team sets up. In the playbook's approximate rollout order they are the third item, following the organization setup guide for Claude Code and the settings reference (which covers precedence and managed-only keys), and coming ahead of permissions and sandboxing.